A platform engineer built log viewers and troubleshooting utilities for her colleagues, and she doubts that an AI agent could cope with output so cluttered. She looks for a case where a model handled a company's homegrown tooling.

Cognition, maker of the AI software engineer Devin, reported one. Claude Fable 5 was the first model to properly use Cognition's internal debugging tools. It paged through logs in the browser and drew conclusions despite the noise.

The claude.com article on Cognition, dated July 10, 2026, ties this ability to the model's horizon, meaning how long it can be self-sufficient. The article says the horizon held because Claude Fable 5 stayed clear-headed in messy context. Earlier models, by Cognition's account, tended to stay at the surface of logs instead of digging for the relevant line.